EFS verification, for Enterprise Frontier Safeguards (beta) on Claude Models on Google Cloud (Anthropic managed), consists of a bucket check and a Claude Console check. In the bucket, test requests should produce new objects under `safeguards-data/slab/`, which are Sealed Safety Data only. In the Console, the workspace's **Cases, transcripts** setting under **Data retention** should show your bucket. Real traffic waits for both results and for 10 minutes after the first new object. If another workspace already writes to the bucket, the first check proves nothing; ask your Anthropic account team.